**Claude Haiku 5.5 release date and API name**

October 7, 2026 is the date on which Claude Haiku 5.5 was released. On the Claude API, the model ID that identifies it is:

```
claude-haiku-5-5
```

The ID is written in lowercase, and the version number 5.5 appears with a hyphen, as `5-5`, in place of the dot used in the model's display name.